**`decode-token` failures and `--no-verify`**

`self-hosted-runner decode-token`, the Claude Code runner subcommand for session tokens, fails in a defined way. If it can't fetch keys from the JWKS endpoint, or can't verify the token, it writes the reason to stderr, prints no claims and exits with code 1. Its `--no-verify` flag is meant solely for offline inspection where the JWKS endpoint is unreachable. The subcommand is part of self-hosted environments, in public beta on Team and Enterprise plans.

```bash
# Offline inspection only
"$CLAUDE_RUNNER_CLAUDE_BIN" self-hosted-runner decode-token --no-verify
```